A university library wants summaries of 80 newly deposited theses, one helper agent per thesis. The developer is sketching a scheme that sends them out in groups and waits for each group to finish.

The grouping comes from a limit in Claude Managed Agents (beta): a session holds 25 child threads at once, and each delegated agent works in its own thread. A roster, the agent list in `subagents.predefined_agents`, would have to run 80 pieces in batches.

A task with more pieces than those 25 threads can hold always calls for a dynamic workflow run, in which the server carries out an agent-written program that runs many agents in phases, without batching. Set `multiagent` to `{"type": "multiagent_20261001", "workflows": {"type": "enabled"}}` (not accepted on Amazon Bedrock), add a `system` prompt line saying when to start a run, and give the session a budget, because every agent in a run uses tokens.